An agent that hunts down flaky tests for a payments team usually finishes cheaply. A handful of times a month it chases an unreproducible failure for hours, and those few runs dominate the invoice. An engineer has been killing them by hand.

For agent loops with a few very costly runs, the Claude Platform offers two controls to set together. A Claude Managed Agents session budget applies to an individual session. Its amount is in cents, so "500" is $5. A workspace spend limit covers the workspace.

The session budget is a tradeoff lever, exchanging cost for intelligence, so the engineer picks an amount with normal runs in mind. The workspace spend limit is the backstop for both kinds of cost lever: free wins such as prompt caching, and tradeoffs such as model choice and effort.